A jurisdiction and a specific question are the suggested starting point for U.S. legal research in Claude. From there, the researcher asks Claude for relevant authorities, has it read the passages that support them, and has it separate holdings from arguments or quoted material. Afterward the researcher follows the citations and reviews the material firsthand. Paxton gives this advice in its Claude marketplace listing for Paxton Legal Research.